# Troubleshooting Claude Approvals: the check passed or didn't run

Claude Approvals adds a check named **Claude Approvals** to GitHub pull requests and follows the repository's policy file, `.claude/approvals.yml`. The text beside the check's name is its title. Three titles mean that Approvals passed or didn't evaluate the pull request.

**"Passed; no approval from Claude"**

The check is satisfied, but Claude left no approving review. If GitHub requires an approval, ask a person for one. Look for causes such as these:

- A policy rule says `claude: comments`.
- One of the changed files has no rule, or is a symlink, a submodule pointer, or a `.gitattributes` file.
- `claude[bot]` opened the pull request, and the Claude Approvals GitHub App isn't installed and linked.

The last cause is fixed by adding that second app. An owner of the GitHub organization installs it on the repository, and an Owner or Claude Ship admin who also owns the GitHub organization links it to the Claude organization. Rerun the check afterward, and keep the required check's source unchanged, since the Claude GitHub App goes on reporting the check.

**"Nothing ran, not blocking: no file is covered"**

Approvals didn't evaluate this pull request. If the changed files deserve a reviewer, ask whoever maintains the policy file to cover them. The person who last changed that file on the default branch is the one to look for.

**"Observe mode ended: not evaluated yet"**

Push a commit or rerun the Claude Approvals check to get an evaluation. Look at the auto-merge setting first: if the check passes, a pull request with auto-merge on can merge at once.